Mastering a long audiobook chapter takes about six minutes, and narrators now rely on the studio's assistant every day. No step needs sign-off, so the developer assumes his short event handler is enough. It is the simple Python streaming loop for Claude Managed Agents (beta), which reads events and answers each custom tool call (a function the client runs) in turn.

For a client that real users depend on, either of two conditions calls for starting from Anthropic's reference custom tool loop instead: a call can need approval, or a call can take over 325 seconds. One is enough, and a six-minute call is 360 seconds.

The reference loop can reconnect or restart, answers calls side by side and retries failed sends. It needs Python 3.11 or later and `anthropic` 2.19.0 or later. The mastering tool must be safe to repeat, since a tool running when the process dies runs again.